At Kofi's firm, the admin has blocked the newest Opus version but left an older one allowed. Kofi, a backend developer on the Anthropic API, habitually types this in Claude Code:

```text
/model opus
```

He can keep the habit. Claude Code treats a model family alias (`opus`, `sonnet`, `haiku`, or `fable`) as a request for the family, not for its newest version. On the Anthropic API and on Claude Platform on AWS, a restricted alias resolves to the newest version of the family that the organization's settings permit, and the substitution notice names that version. `/model <alias>` is rejected only when every version of the family is restricted.

Before v2.1.205, an alias was substituted or rejected based on its newest version alone, even when an older version of the same family was allowed.